A wait of several weeks is possible when a vendor's customer asks Anthropic directly for zero data retention (ZDR) on Covered Models, because Anthropic reviews each request individually. This route applies to Claude Platform vendors that Anthropic has told to use it. The vendor sends an enrollment link to the customer (called an end customer), and the customer follows it to apply at portal.anthropic.com, which is the Verification Portal.